**Letting Claude visit websites from Cowork**

An owner of a Claude Team or Enterprise organization, where members see **Chat** and **Cowork** separately, chooses how Claude may open websites in Cowork, and can also allow no browser at all. To have Claude work in a member's own Chrome, the owner enables Claude in Chrome. To have it use the browser that comes inside the desktop app, the owner enables the built-in browser. The two choices are independent, so both can be on together.